**Which MCP Inspector flags judge a load test's result?**

I don't want to eyeball the summary each time. Are there flags for setting limits on errors or latency, or for checking against a baseline?

Both exist. The threshold flags are `--load-max-error-rate` for the error rate, `--load-max-p50`, `--load-max-p95` and `--load-max-p99` for latency percentiles, and `--load-min-throughput` for throughput. The first four are maximums, and the throughput flag is a minimum. To compare a run against a baseline, the MCP Inspector provides `--load-baseline` and `--load-max-regression`. All of these belong to the `--load-*` family, so each one needs `--load` on the same command.